**Decision guide: prompt caching, pre-warming or message threads on the Claude API**

Three Claude API techniques deal with input that repeats across calls, and each addresses a different cost.

**Short tasks on modest prompts: cache for the price.** Prompt caching stores the prefix (the repeated start of a prompt) so the model need not reprocess it. In the Claude Cookbook's latency eval of November 2, 2026, Opus 5.5 at medium effort ran tasks averaging 3.5 calls on prompts near 17,000 tokens. Caching took the cost per task from about $0.25 to about $0.04, an 85% drop. Neither accuracy (99.0% uncached, 98.4% cached) nor wait changed significantly: p90 time to first token was 0.70s versus 0.69s, and p50 time to last token was 6.1s versus 6.2s, within run-to-run noise. With a prefix that small, there was little for a cache read to skip.

**A long prefix and bursts of traffic: pre-warm.** Pre-warming writes the shared prefix into the cache ahead of real requests. It fits when idle stretches last longer than the cache entry does. The same cookbook measured the first answer on a 146,000-token prompt with Haiku 5.5 at low effort: 1.0 seconds without a pre-warm and 0.8 seconds with one. Because cold reads slow down as tokens increase, the benefit scales with prompt length. A one-hour cache covers those idle stretches as an alternative to running a pre-warm timer.

**Steady traffic: don't pre-warm.** Regular requests keep the entry alive, and an extra warm-up call is simply billed.

**A conversation that is large to send: use message threads.** Even with caching, each call uploads the entire conversation, and the API validates and tokenizes it again. Message threads hold the conversation on the server so it isn't resent, which matters more as images, documents or hundreds of tool results pile up.